`parsed_output` is null in the Python and TypeScript Claude SDKs when `messages.parse()`, the method that validates a structured-output response against its schema, receives a response with empty `content`. JSON that was cut short is handled another way: `messages.parse()` raises an error. Both situations can follow `stop_reason: "schema_enforcement_failed"` on Claude Opus 5.6 and Claude Sonnet 5.6, so callers need an error handler and a null test. The Python test looks like this:

```python
if response.parsed_output is None:
    ...  # content was empty
```